A university student who codes with a screen magnifier notices that part of the Claude Code interface is hard to follow at high zoom. For weeks he has worked around it by resizing his terminal window, and he complains about it in a class chat where nobody can fix it.

The place to report the problem is the Claude Code issue tracker, at https://github.com/anthropics/claude-code/issues. It takes reports when something doesn't work with a screen reader, a magnifier, or a terminal, so his case qualifies even though he doesn't use a screen reader.

He opens an issue there and mentions his assistive technology in the title, naming the magnifier alongside a short description of the problem. In the report itself he includes his operating system, his terminal application, and the magnifier's name and version.